**ES256 and Anthropic's public keys in Claude Tag token verification**

ES256 is the one signing algorithm a verifier may accept on a Claude Tag identity token, and any other `alg` value, `none` included, is grounds for rejection. The keys come from `https://identity.anthropic.com/agents/jwks.json`, a public JSON Web Key Set that needs no authentication to fetch. They rotate, so a service you run selects the key by the token's `kid` header instead of pinning one. Testing the JWT against such a key with ES256 is the signature check, one of five required for Federated agent access tokens.